**How long `claude -p` waits for background work**

Ten minutes is the default limit on idle waiting after the last turn of a non-interactive Claude Code run started with `-p`, when background work like a subagent or workflow is still pending. The limit covers idle time: it restarts whenever Claude takes a turn to process a background result. From Claude Code v2.1.182 onward, you can change it by giving a number of milliseconds (default `600000`, or `0` for no limit) in the environment variable `CLAUDE_CODE_PRINT_BG_WAIT_CEILING_MS`. This example allows 20 minutes:

```bash
export CLAUDE_CODE_PRINT_BG_WAIT_CEILING_MS="1200000"
```